**Q: I'm new to device trials. How does the clinical-trial-protocol skill describe a device's regulatory status in the protocol?**

Subsection 6.1, written in Step 3 of the clinical-trial-protocol skill from Anthropic's anthropics/healthcare repository, identifies the device by name, gives the manufacturer's name and location, and states the FDA classification (Class I, II or III) with product code. The regulatory status entry then depends on the device's situation:

- If 510(k) cleared, it gives the K-number and clearance date.
- If De Novo, it gives the DEN-number and classification date.
- If PMA approved, it gives the P-number and approval date.
- If investigational, it uses the wording "Investigational device, IDE application [submitted/pending/approved], IDE number [if applicable]".